# Design note: protecting thinking across an on-demand compaction swap

**Scope.** This note covers an application that uses on-demand compaction on the Claude API (beta header `compact-2026-09-04`) with a model that has preserved thinking. On-demand compaction returns a signed `compaction` block that summarizes the messages sent. The "swap" is the step where the application removes those messages and puts the block first in `messages`.

**Problem.** Two swap mistakes can get through without any error response, so a successful request does not prove that the history is right. On models with preserved thinking, each mistake also invalidates thinking.

| Mistake | What Claude receives | Thinking invalidated on models with preserved thinking |
|---|---|---|
| A later request omits the block | No summary | Thinking since the swap, and earlier thinking unless the full history is resent |
| Summarized messages remain after the block | Those messages again | Thinking already in those messages and after them |

A third risk arises earlier, in the compaction request itself. Its system prompt and tools should be the ones used throughout the conversation. If they differ on a model with preserved thinking, the thinking in any kept turns becomes invalid.

**Decisions.**

- The compaction request reads its system prompt and tool definitions from the same place as ordinary turns, so the two cannot drift apart.
- The application records which messages it sent for compaction. When the block arrives, it deletes exactly those messages and keeps anything added since.
- After a swap, the request builder verifies that each outgoing request has one `compaction` block and that the block comes first.
- No code trims the first message of the history after a swap, because that message holds the block.